Next quarter's budget spreadsheet at a furniture wholesaler has a line reading "inventory agent: minus 50% after queuing." The agent reconciles warehouse counts on a schedule and runs as Claude Managed Agents sessions. The developer reasons that since no person waits on the output, the discount for deferred work should apply.

The line has to come out. The discount in question is batch processing, which takes 50% off every token in a request, and it is not available for Managed Agents sessions, however unattended they are.

Work qualifies for the discount when it is sent as Claude API batch requests, which are single-shot and cannot run a tool loop midway. The wholesaler could sometimes get there by fetching the counts beforehand and sending one flattened request, but that is a redesign that changes how the model reasons. Anthropic's Batch Processing documentation lists current mechanics and availability.